`awarded` is a list of objects on the selection record in Anthropic's claude-for-manufacturing plugin, where that record captures a buyer's choice among supplier bids. The supplier-bid contract requires the list only when `decision` is `award` or `split_award`. Each entry carries `bid_ref`, `supplier_id`, `supplier_name`, `breaks`, `tooling_price`, `lead_time_production`, `validity_until` and `approval_status`. A break is a quantity break, and each one holds quantity, uom, unit_price and currency as they appear on the bid. One break from the contract's sample data:

```yaml
breaks:
  - { quantity: 50, uom: each, unit_price: 3.10, currency: USD }
```